**Glossary for platforms running Enterprise Frontier Safeguards on Google Cloud**

These entries cover Enterprise Frontier Safeguards (EFS), in beta (Preview on Google Cloud), as used on Claude Models on Google Cloud (Google managed) by a platform, meaning a company that serves Claude to its own end customers.

**Default workspace.** The Anthropic workspace whose ID is passed as `workspace_id` when a user profile is created. It is not what divides EFS traffic from other traffic here, although a workspace does that on Claude Platform.

**Eligibility list.** Anthropic's downloadable list that end customers are matched against. Its ID begins with `elst_` and is passed to the profile creation call.

**Google Cloud project.** The boundary between EFS traffic and other traffic on this offering.

**Response file.** The platform's answer to a Safety Case, written to the same bucket at `review-responses/CASE_ID.json`.

**`review-cases/`.** The bucket path where Safety Cases appear. Like the response path, it contains no organization ID.

**Safety Case.** What automated review produces when it finds possible misuse. The platform investigates it and responds within 7 calendar days; otherwise Anthropic may take action.

**Safety Case ID.** The case's `id`, which replaces `CASE_ID` in the response file's name. On Google Cloud it is a UUID and does not begin with `rvc_`.

**Safety Cases API.** Not available on Claude Models on Google Cloud (Google managed). Responses are saved as files in the bucket.

**`slab/`.** The bucket path to inspect after a test request. A new file should be there within a few minutes.

**User profile.** The record for one end customer. The platform stores its ID, which begins with `uprof_`, and sends it on every request made for that end customer.